`session.error` is an event on a self-hosted Claude Managed Agents session's stream that should be reported without ending the read loop. The server can retry a failed model call and still complete the turn. In Python, guard against an absent `event.error` before reading its message:

```python
for event in stream:
    match event.type:
        case "session.error":
            error_message = event.error.message if event.error else "unknown"
            print(f"\n[Error: {error_message}]")
```

Here `stream` is the session's open event stream, and the error case has no `break`.